**Q: We already put a wrapper script called `claude` on everyone's `PATH`. That catches everything Claude Code runs, right?**

No, it misses some important processes. A wrapper on `PATH` only runs when something looks up the `claude` command. Claude Code's background service, and the agent view sessions that the service hosts, start from the binary's direct path and never perform that lookup, so your wrapper can't reach them.

To route those processes through your launcher, set `CLAUDE_CODE_PROCESS_WRAPPER` (Claude Code v2.1.208 or later) or the equivalent `processWrapper` setting (v2.1.210 or later) to the launcher's absolute path. Keep the `PATH` script too, since it covers the sessions people start by hand in a terminal. On Windows the variable is ignored and processes run unwrapped.